The same kind of security bug keeps appearing in a tech lead's pull requests, even though the team wiki has a page warning against it. He wants the rule followed while code is written instead of being repeated in review.

Anthropic Deputy CISO Jason Clinton described this pattern on July 21, 2026: teams wrote secure coding guidelines for recurring vulnerabilities, but the guidelines were difficult to enforce and rarely standardized.

Anthropic encodes its guidelines in CLAUDE.md files, which give the agent instructions, and in references to org-wide skills. The code then follows these practices the minute it is generated. The process is a closed loop: once an agent discovers a bug class, the relevant file is updated to prevent it recurring in future code.

Clinton cautions that this doesn't mean all code comes out perfect, so Anthropic also reviews the generated code for security problems.